**Q: I noticed that `zod` isn't a regular dependency of `@anthropic-ai/sdk`. My guess is that the SDK needs to use whichever copy my own project has. Did I get that right?**

That is the reason. In the Anthropic TypeScript SDK, `zod` is an optional peer dependency. Callers pass their own zod schemas to the SDK's helpers, so the SDK has to use the caller's copy of the library.

The CLAUDE.md file of the anthropic-sdk-typescript repository states both the arrangement and its cause in those terms: the schemas come from the caller, and the library that the SDK uses with them must come from the caller as well.